**Decision guide: trusting your own certificate authority in self-hosted Claude Managed Agents**

A self-hosted Claude Managed Agents server sends risk detection email only through an SMTP server that offers STARTTLS with a certificate it trusts, reached directly on port 587 or another port you configure. If your own certificate authority (CA) issued that certificate, the server has to be given the CA certificate. Where it goes depends on the platform and on what is already configured.

**Docker Compose, with `SSL_CERT_FILE` already set in `.env`.** Add the certificate to the file that the variable points to.

**Docker Compose, with no `SSL_CERT_FILE`.** Save the certificate as `ca.pem` next to `docker-compose.yml` and make it readable:

```bash
chmod go+r ca.pem
```

In `docker-compose.yml`, uncomment the mount to `/etc/cma-server/ca.pem`, and add `SSL_CERT_FILE=/etc/cma-server/ca.pem` to `.env`. A `cma-server` service that defines its own `volumes:` list needs the mount in that list as well. This path carries ongoing work: every upgrade requires copying `ca.pem` and redoing the `docker-compose.yml` edits before the new stack starts.

**Kubernetes, with `server.trustedCA.configMapName` set.** Add the certificate to the `ca.pem` in the ConfigMap that the value names, because other connections can be using that ConfigMap.

**Kubernetes, with that value unset.** Create a ConfigMap from your file, then set `server.trustedCA.configMapName` to `cma-trusted-ca`:

```bash
kubectl -n cma-server create configmap cma-trusted-ca --from-file=ca.pem
```

All four branches end with a restart of the server.